`--check-integrations` is a flag of the `cold-start-interview` skill in Anthropic's claude-for-legal law-student plugin. It re-runs only the integration-availability check from Part 0 of the interview and updates `## Available integrations` in the student's profile. The role and the rest of the profile are left untouched. It is meant for use after adding or removing an MCP connector.

```
/law-student:cold-start-interview --check-integrations
```